**Which credentials does the Claude Code Analytics API accept? Admin key only?**

An Admin key is one of several choices. The Claude Code Analytics API is part of the Admin API on the Claude API, so it requires Admin API credentials, and these qualify:

* A Console Admin API key
* An access token carrying the `org:admin` scope
* A personal key or service account key scoped to the organization

With the third option, the key has the permissions of the user or service account that it belongs to. Scope matters as well: any key limited to a single workspace won't work. A Console Admin API key goes in the request header like this:

```bash
-H "x-api-key: $ANTHROPIC_ADMIN_KEY"
```